The `agent_paused` error code identifies requests that a self-hosted Claude Managed Agents server rejects because the agent is paused. It appears in `error.details.error_code` of a `400` response. New sessions, messages, and tool confirmations all receive it, as do new sessions of any coordinator that lists the paused agent as a subagent. Tool results are the exception: the server keeps accepting them, unless the same request also contains an interrupt.